Rich admin dashboards, Grafana MCP chat applications and dark mode implementations share a history in Anthropic's customer story: each was a long-standing backlog item that eventually got built. The tool that made their completion possible was Claude Code, and the company that cleared them from its backlog was Classmethod, a cloud integrator in Japan.